**Walkthrough: one run of Austin Lau's /rsa workflow in Claude Code**

Responsive search ads (RSAs) are a Google ad format that, according to Anthropic's January 2026 article on its Growth Marketing team, demands 15 unique headlines. The copy needs refreshing every few weeks while keeping brand voice and conveying value propositions. Anthropic growth marketer Austin Lau noted that strict character counts make Google's copy requirements less flexible. He built a Claude Code workflow for this job, and a run goes as follows.

1. **Start the command.** Austin types the custom slash command that he created for responsive search ads:

   ```
   /rsa
   ```

2. **Supply the inputs.** Claude Code asks for campaign data, existing copy and keywords.

3. **Check against the skills.** Claude Code cross-references those inputs against Agent Skills that Austin created. They cover Anthropic's brand tone and voice, product accuracy, and Google Ads RSA best practices.

4. **Refine the draft.** The first output is a starting point. "Claude is a great brainstorming partner, but sometimes it doesn't get it right on the first try," Austin said of his experience. He goes back and forth with Claude, asking of each headline whether the value proposition lands, whether the tone is right, and whether it stands out from competitors.

5. **Export.** When the copy feels right, Claude Code combines everything into a CSV file holding the relevant campaign and ad group columns along with 15 headlines and 4 descriptions per ad.

6. **Review, then upload.** The file goes directly into Google Ads once it has passed manual review.

Human judgment enters before step 1 as well. Austin said that all of the copy and examples provided to Claude were written in partnership with Anthropic's product marketing and copywriting teams.